# Troubleshooting a `503` on a Claude Tag Bundle's repositories

**Applies to:** the Claude Tag API, a beta limited to Claude Enterprise organizations (header `anthropic-beta: experimental-claude-tag-2026-10-21`). A Claude Tag Bundle has repositories, plugins, credentials and domain entries. This entry covers its repositories.

**Symptom:** A request for a Bundle's repositories comes back with status `503`.

**Cause:** Either GitHub failed or refused Claude's requests, or Anthropic couldn't finish one of its checks. The failure doesn't mean that nothing happened, because the API might have stored part of your change or all of it.

**First response:** Most Claude Tag API requests that get a `503` are simply resent unchanged, but repository requests are an exception.

1. Read the repository list again to learn what was stored.
2. Decide whether you still need the change.
3. If you do, retry with exponential backoff, waiting longer after each failure.
4. Cap the number of attempts. Some causes last, so more retries won't help with them.

**If the `503` doesn't clear:** Stop retrying and check two things.

- **Data location.** An organization that stores data outside the US receives a `503` every time it adds a repository or a plugin, and every time it adds or updates a credential or domain entry. When the failing request adds or updates something in a Bundle, ask your Anthropic account team whether your organization stores its data outside the US.
- **A blocked GitHub App.** Go through the GitHub organizations in the Bundle and confirm that none of them blocks Claude's GitHub App. An IP allowlist is one way that such a block happens.

Contact support when neither check explains the error.